Running your own prompts at several levels and comparing the results is the way to decide how far reasoning costs can be trimmed on the Claude API. The comparison matters because difficult tasks can come out worse when Claude reasons less. A lower level reduces both the frequency and the duration of thinking, which shrinks the bill for it. The setting being tested is effort.